To let an existing `coordinator` agent in Claude Managed Agents (beta) start workflow runs or define its own subagents, a developer changes its type with one agent update that carries a complete `multiagent` block. The agents it delegates to go under `subagents.predefined_agents`, and those entries need no reformatting. An advisor, if the agent has one, is written as `{"type": "enabled", "model": "..."}` under `advisor`, naming the advisor's model. The block's `type` becomes `"multiagent_20261001"`. All of it has to travel in that single update. The new type is not available on Amazon Bedrock.